Personal Finance in Claude can't be opened after a paid plan ends. The end of the plan does not disconnect anything, though: linked banks stay linked until the user unlinks them. A subscriber who is cancelling Claude Pro, Max, or Ultra and doesn't plan to come back should unlink their banks before the plan ends.